**My `system` prompt is one big string: instructions plus a 50-page agreement. How do I make Claude cache it while the questions keep changing? I'm using Python.**

Turn `system` into a list of text blocks, with instructions first and the document second, then mark the document block as the cache breakpoint:

```python
client = anthropic.Anthropic()

response = client.messages.create(
    model="claude-opus-5-6",
    max_tokens=1024,
    system=[
        {
            "type": "text",
            "text": "You are an AI assistant tasked with analyzing legal documents.",
        },
        {
            "type": "text",
            "text": "Here is the full text of the agreement: ...",
            "cache_control": {"type": "ephemeral"},
        },
    ],
    messages=[{"role": "user", "content": "What are the termination terms?"}],
)
```

Prompt caching on the Claude Messages API stores the prefix up to and including the marked block. Because the document is last, the entire system message is cached, instructions included. The user's question comes after the breakpoint and stays uncached.